**One setting, two components, and a scheme that looks wrong**

A veterinary clinic group wants Claude Enterprise to look up open appointment slots from a scheduling server on its internal network. Outbound traffic there has to leave through a gateway at `proxy.example.corp:3128`. The developer typed an `https://` address into one container and wonders whether that is enough.

The MCP tunnel stack supports this kind of gateway, an HTTP forward proxy, through the `HTTPS_PROXY` environment variable. Two components of the stack can connect to Anthropic through it, and both need the variable: the setup component and the tunnel client. Despite the variable's name, its value has to start with `http://`:

```
HTTPS_PROXY=http://proxy.example.corp:3128
```

On Helm the value goes into `values.yaml`, and on Docker Compose into `docker-compose.yaml`. If the forward proxy requires credentials, a rule that admits the stack without them is the preferred route.